**Teachers keep asking whether the lesson builder froze**

A lesson-planning tool on Claude Sonnet 5.5 pulls standards, worksheets and reading lists through tool calls. Its side panel shows Claude's short notes between those calls, using `type: "between_tools"`, which returns the note text on Claude Sonnet 5.5 with no beta. The notes arrive too rarely, and the developer has been padding the panel with a fake "Still working" timer.

These notes are progress updates, and Claude can skip the update before any tool call. Claude Platform offers two remedies. The first is to ask for updates in the system prompt:

```text
Before you call a tool, tell the teacher what you found and what you are looking up next.
```

The second is to follow the example "Reminding a quiet agent to send progress updates", which counts silent tool-calling steps and sends a turn-scoped system message asking Claude for an update.